**I assumed the helper scripts in the Enterprise Admin Console were only for Claude Desktop. Can our developers' terminal Claude Code use them too?**

It can, provided that your organization manages Claude Code in the terminal from the Enterprise Admin Console. In that setup Claude Code can run two scripts: the **Helper script** on your **Connection** page and the **OTLP headers helper script** on your **Telemetry & updates** page.

Claude Code checks each script before running it. On macOS and Linux, the developer's account must be unable to change the script or the related files and folders, and on Windows the script must be installed under `C:\Program Files`. When a script doesn't run, the developer can run `/status` in Claude Code to see the reason.